**Q: We'd like the set of plugins Claude uses in Slack to live in Git and be applied by CI. Can the same Claude Tag calls upload the plugin files too?**

The first half is a good fit. The Claude Tag Bundle plugins API decides which plugins a Bundle loads into Claude's Slack sessions. It suits keeping a version-controlled list of those plugins, giving a team a plugin from a pipeline, and making a plugin stop loading in Slack.

Uploading isn't part of it. To upload a plugin or change what's inside one, your CI job calls the separate Plugins API. The Bundle update only deals in plugin IDs, and it replaces the Bundle's whole list each time. The Claude Tag API is a beta limited to Claude Enterprise organizations.